MagicDocs is an AI referral coordinator for specialty medical practices, built by Insight Health. It reads inbound patient documents (faxes, referrals, prior-authorization requests, labs, and medical records), extracts the clinical details, matches each document to the right patient, and writes structured data into the electronic health record (EHR). As of Anthropic's September 2026 article on healthcare organizations using Claude Tag, Insight Health served 1,100+ practices across 56 specialties.